An agent that sends the same tools and the same system prompt with each Claude API request can cache the two together. The placement that achieves this in the Claude Go SDK is the last system block. `System` is a slice of `anthropic.TextBlockParam` values, so prompt caching is configured block by block, and the final one gets the `CacheControl` field.

```go
System: []anthropic.TextBlockParam{{
    Text:         longSystemPrompt,
    CacheControl: anthropic.NewCacheControlEphemeralParam(),
}},
```